**Walkthrough: adding a redirect URI to a live Linked billing app, seen from both sides**

Linked billing (beta, part of Claude Platform OAuth) connects a developer's app to customer organizations that pay for the Claude API requests billed to them. This walkthrough pairs each developer action with its effect on customers. It assumes an **Active** app and an organization without invoiced billing; with invoiced billing, the edit starts no review.

**The developer edits.** Redirect URIs are on the **Settings** tab in the Claude Console, while name, logo, and homepage are on **Appearance**. Customers notice nothing so far.

**The developer clicks Save changes.** A dialog box opens, and the edit is still unsaved. It may ask for domain proof first.

**The developer clicks Save and send.** The change is saved, takes effect at once, and goes to Anthropic. A logo edit would end differently, with **Send to review** in a dialog where canceling keeps the existing logo.

**While approval is pending**, three kinds of customer have different experiences:

- One who linked last month stays linked, and billed requests go through as before.
- One who unlinks needs a person on the **Test users** list to link again, because new connections are limited to test users.
- One who changes a spend cap falls under the caps-while-testing rules, which require each person linking to a non-live app to set a monthly cap of $50 USD or less.

**The review ends.** The limit on new connections runs until approval; if Anthropic rejects the change, it continues.